**Q: Is zero data retention a single yes-or-no for all of Claude Platform? Same question for HIPAA readiness.**

Neither should be treated as one blanket answer. Eligibility under zero data retention (ZDR) and HIPAA readiness is documented feature by feature, in Anthropic's guidance on the API and data retention.

In practice, one feature's status tells you nothing certain about another's. An application that combines prompt caching, the Files API and batch processing is using three features, and each has to be looked up individually. Check ZDR and HIPAA readiness as separate questions for every feature, and repeat the check when you adopt a new one.